Work with legal citations is covered by three tools in a Claude plugin whose listing promises to "extract and verify legal citations against a canonical database." The tool names are `extract_citations`, `analyze_citations` and `resume_citation_analysis`. They belong to the CourtListener plugin, which connects Claude to the legal research platform of the nonprofit Free Law Project.